**Q: Planning a trial of `claude-opus-5-6` for an agent that refactors code for hours. Is that a sensible fit, and will my request settings be rejected?**

It fits. Claude Opus 5.6, whose model ID is `claude-opus-5-6`, is built for long-running agentic coding and for knowledge work. If your agent runs on Claude Opus 5.5 today, the thinking, effort, and tool choice settings it sends are accepted by Claude Opus 5.6 too.

Matching settings don't make the move risk-free. Other changes can break code written for Claude Opus 5.5, including a 30-day data retention requirement and errors for edited earlier turns, so follow the Claude Opus 5.6 migration guide. On a cloud platform, check that platform's model ID and setup first.